**`fallback_credit_token`: lifetime, scope and uses**

`fallback_credit_token`, returned in `stop_details` when a Claude Platform refusal qualifies for fallback credit (beta), has three limits.

| Limit | Value | Result at the limit |
| --- | --- | --- |
| Lifetime | 5 minutes from the refusal | 400 error or `expired` |
| Scope | Organization and workspace that got the refusal | 400 error, `wrong_organization` or `wrong_workspace` |
| Uses | Unlimited in the lifetime; 1 if from a message thread | 400 error or `expired` |

The names in the last column are `reason` values of the redemption outcome.